A few seconds of "bot offline" in the middle of a run can come from the hosting platform closing a bot's WebSocket, after which the bot reconnects without anyone's action. The Agent Battle event server README, in the anthropics/cwc-workshops repository, describes this behavior for one host in particular and puts the limit at 60 minutes per WebSocket connection. That host is Google Cloud Run, hosting option B for the event server.